**Handling `schema_enforcement_failed`**

`schema_enforcement_failed` marks a Claude Opus 5.6 response that doesn't match the schema supplied for structured outputs or strict tool use. The case is rare, and Claude Opus 5.5 never returns this stop reason. Amazon Bedrock reports the mismatch as an error, not as a stop reason. Read the stop reason first and deal with the failure, and only afterward parse the JSON or execute the strict tool call.